Turning a video into shareable clips is possible from within Claude when the video is a recording of an event, a stored video, or one reachable at a public URL. The same workflow covers looking through the clips that were produced and downloading them. The plugin that provides this, according to its entry in the Claude marketplace, is Restream.